**Which field holds the guidance when `claude-opus-4-8` is my advisor? I'd like to print it while developing, and maybe fix its typos before resending.**

Print `content.text`, but don't edit it. Claude Opus 4.8 returns plaintext when it serves as the advisor, the model that your executor model consults through the advisor tool (beta, Messages API). Its result block has this form:

```json
{
  "type": "advisor_tool_result",
  "tool_use_id": "srvtoolu_abc123",
  "content": {
    "type": "advisor_result",
    "text": "..."
  }
}
```

Being readable doesn't make the block editable. The plaintext `advisor_result` variant follows the same rule as the encrypted `advisor_redacted_result` variant: later requests must carry it back unchanged. Work on a copy of the text if you want a cleaned-up version for display.